A result of `not_attested` in Security posture data from the Compliance API means a manual control has no person's statement currently backing it, for example because the earlier statement was cleared or reached its end date. Automatic controls behave differently in the same situation: the comparison of current and recommended values decides their result. Both behaviors describe what Security posture in claude.ai does when no attestation is in effect, with the check governing automatic controls and Not attested applying to manual ones.